An open-source maintainer finds that a rule works for builds from her main branch but not from a feature branch. Going by the field's name, she expected anything starting with the same text to match.

In the `anthropic_federation_rules` data source of the Anthropic Terraform provider (public beta), a federation rule's `match.subject_prefix` is compared with the verified JWT's `sub` (subject) claim. Despite the name, the comparison is exact unless the value ends with `*`, in which case it becomes a prefix match. The provider's documentation gives this placeholder example:

```
repo:my-org/my-repo:ref:refs/heads/main
```

Having no trailing `*`, it matches only a `sub` identical to it. A value such as `repo:my-org/my-repo:*` ends with `*` and would match any `sub` that begins with `repo:my-org/my-repo:`. She should check the final character of her rule's value.